`SKILL.md` may sit at the root of an Agent Skill upload in the Claude Skills API when the request does not send the `skills-2025-10-02` beta header. With the header, the uploaded files must be inside a top-level directory whose name matches the Skill's `name`. The stored paths come out the same with either layout.